Daniel sells photography prints to galleries and invoices them in Airwallex. Some galleries pay online and others by bank transfer, and he asks how a reminder reaches each of them and what link it contains.

Airwallex Billing has no API to email an invoice, so there is no send tool. The invoice-chase skill in Anthropic's Small Business plugin sends Airwallex reminders through the mail connector instead, or returns them as copy. The pay link in the body is the invoice's `hosted_url`, its hosted pay page. That field is present only for `CHARGE_ON_CHECKOUT` invoices. An `OUT_OF_BAND` invoice, which is paid by bank transfer, may carry only `pdf_url`, and the skill uses `pdf_url` when there is no hosted page. Daniel's bank-transfer galleries may therefore get a link to the PDF rather than a pay page.